Which identity should receive access to an Azure Key Vault key that will serve as a customer-managed encryption key (CMEK) for Claude? Only one qualifies: the application with client ID `8635ae1a-3e5d-44e8-a4ed-e0f614466f87`. A value that reached you through an email or a chat message must never be used in its place. The application behind that client ID is multitenant, belongs to Anthropic, and is called `anthropic-cmek-client-us`.